**My mod starts some work near the end of a `claude -p` run. Is there a way to make Claude Code hold on until that work is done?**

Yes, for a limited time. Claude Code 2.1.333 added `$.session.waitUntil` for mods, the plugin code that reaches Claude Code through calls on `$`. When a mod registers work with `$.session.waitUntil`, `claude -p` runs and SDK runs wait for that work at exit. The wait has a ceiling of 30 seconds, so plan for the registered work to complete inside that window. The changelog entry names those two kinds of run, `claude -p` and the SDK, as the ones that wait.